**Lowering a plugin's always-on cost**

The always-on cost of a Claude Code plugin, meaning the tokens it adds to every session where it is enabled, can be cut by its maintainer in two ways. One is shortening skill and agent descriptions, keeping in mind that a shorter skill description can stop the skill from triggering. The other is splitting a large plugin so that users install only the components they need. A person who merely uses the plugin has two options: disable it or uninstall it.